Client code that expects every thread's `agent` to have an `id` doesn't fit some workflow threads in Claude Managed Agents (beta). An agent defined by the dynamic workflow itself lacks `id`, `version` and `multiagent`; it displays the workflow-given `name`, `description` and `system`, and is marked `type: "inline"`. The other kind of run thread shows a snapshot of an existing agent and looks like a thread delegated to a roster agent, apart from its non-null `workflow_run_id`. Those snapshot threads belong to agents listed in `workflows.predefined_agents`.